**A delivered result gets ignored next to the user's words**

The general pattern for async tools on the Claude API puts a late result, the delayed output of a slow custom tool call, ahead of the user's text in one message. One model overlooks the result more often in that arrangement. For it, when the user writes during the wait that follows an ended turn, the order becomes: result alone, then Claude's response, then the user's text in a later request. That model is Claude Haiku 5.5.